After several rounds, a biotech scientist has about thirty designs left, all picked using scores from the same few structure predictors. She wants a second opinion from a tool that played no part in choosing them. Step 6 of the step catalogue in Binder Gauntlet, the binder design guide in Anthropic's anthropics/life-sciences repository, provides it as a final GPU pass with a held-out predictor. She puts the thirty or so selected designs into one FASTA file and runs them through the predictor she did not use in steps 3–5. This pass uses more seeds than the screen did and writes to `predictions/final/`. She then repeats step 4, which covers scoring, pose agreement and clustering, once more over that folder.